**Do I need to call `connect()` before every request my MCP App makes? I've been putting it at the top of each click handler.**

Move it out of the handlers. In an MCP App's TypeScript UI code, `app.connect()` establishes communication with the host, which is the application rendering your UI, such as Claude on the web or Claude Desktop. It should be called once, when your app initializes. The usual place is the top level of the module, right after the `App` instance is created:

```typescript
import { App } from "@modelcontextprotocol/ext-apps";

const app = new App({ name: "Get Time App", version: "1.0.0" });

app.connect();
```

Your click handlers can then use that same `app` object, for example to run `app.callServerTool()`, without another `connect()` call in front of each one.